**Does Claude Code's `language` setting affect only Claude's replies?**

It controls two more things. The same value decides the language for voice dictation and for the session titles Claude Code generates automatically. Dictation comes with a limit that responses don't have: it supports a fixed list of languages, whereas responses accept any language name Claude can read. A value that works for replies therefore isn't guaranteed to be a supported dictation language.

```json
{
  "language": "japanese"
}
```

If you leave `language` unset, which is the default, session titles follow whatever language the conversation is in.